Teams that reach Claude through Microsoft Foundry or Claude Models on Google Cloud (Google managed) can add logging, custom retries or request annotation around their Messages API calls with any model. Amazon Bedrock and Amazon Bedrock (bedrock-runtime) offer the same coverage. The tool for this is Anthropic SDK middleware, which is available, not beta, for the Messages API on these four platforms.